Rui has finished a long stretch of work on a login migration in the Claude Code terminal and now needs to fix a typo in an email template. He hesitates to start fresh because he may need the migration discussion again next week, so he usually just keeps typing in the same conversation.

Staying put means the template fix keeps paying for the migration's history. Running `/clear` between unrelated tasks starts over and stops that. In the terminal, he can add a name:

```
/clear oauth-migration
```

The name is attached to the session he is leaving, not the new one. When the migration comes back up, Rui runs `/resume` and finds that session under `oauth-migration`.